To see which GoHighLevel AI agents are available in a location, and what knowledge-base resources that location has, a Claude user can turn to one of the skills in the MakeBox for GoHighLevel plugin. The location in question has to be an authorized one. Within the plugin, which connects the GoHighLevel CRM to Claude, this inspection skill is named makebox-ghl-ai-agents.